**Q: I figured the things Claude Tag remembers were locked to an admin, or to whoever saved them. Is there any way for a regular team member to see or fix them?**

There is, because the memory isn't restricted that way. Claude Tag adds Claude to a channel in a team workspace like Slack, and as Claude follows the channel it can remember important details and save instructions. Anyone can read and update that memory by tagging Claude in the channel. If a teammate saved an instruction that has since gone out of date, you can tag Claude to see what it has stored and to change it. Claude Tag is available for Team and Enterprise accounts.